**I never set a system prompt in my Claude Agent SDK script. It still gets Claude Code's safety rules automatically, right?**

No. When `system_prompt` (Python) or `systemPrompt` (TypeScript) is left unset, the Claude Agent SDK falls back to a minimal default prompt. That prompt covers tool calling and omits everything else in the `claude_code` preset, which is the Claude Code CLI's own system prompt. The security and safety instructions are among the omitted content.

The minimal default is meant for a thin tool-calling loop with no agent persona, where you supply all of the behavior in the user prompt. If you wanted Claude Code's guidance instead, request it explicitly, for example in Python:

```python
options=ClaudeAgentOptions(
    system_prompt={"type": "preset", "preset": "claude_code"},
)
```